An Anthropic organization that wants to trust an outside OIDC identity provider for the RFC 7523 jwt-bearer grant can record that trust as code with Terraform. The tool for this is the Anthropic Terraform provider, a public beta release whose only official source address is `anthropics/anthropic`. Within that provider, the resource that registers the external identity provider is `anthropic_federation_issuer`. Each instance of it stands for one registered IdP that the organization accepts for that grant.